An oral-history project feeds hundreds of interview transcripts to Claude Opus 4.6 for indexing. Its upgrade checklist has a line that reads "resize transcript batches for the new model", and the developer has set aside a week for that step.

The step is unnecessary as far as the stated limits go. Across the six current Claude Opus versions, the context window stays at 1M tokens and the max output stays at 128K. That holds for `claude-opus-4-6`, `claude-opus-4-7`, `claude-opus-4-8`, `claude-opus-5`, `claude-opus-5-5` and `claude-opus-5-6`, all of them Active. A move from Claude Opus 4.6 straight to Claude Opus 5.6 neither raises nor lowers those two ceilings, and the same is true of any stop in between. The new model ID has to be one of those exact aliases, because an incorrect ID causes an error from the Claude API.